`zoomSdk is not defined` and `SyntaxError: redeclaration of non-configurable global property` are two JavaScript errors that the Zoom plugin's troubleshooting guide lists for Zoom Apps. The first means that the Zoom Apps SDK script is not loaded, and it is fixed with a script tag:

```html
<script src="https://appssdk.zoom.us/sdk.js"></script>
```

The second is caused by declaring `let zoomSdk` in the app's code. The guide's fix is to use a different variable name:

```javascript
let sdk = window.zoomSdk
```